**My startup code treats every MCP server that isn't "connected" as broken. One keeps showing "pending". It's dead, right?**

Not necessarily. In the Claude Agent SDK, a status of `"pending"` in the `init` system message doesn't mean the MCP (Model Context Protocol) server failed. The server may simply not have connected yet, or its tool list may have been served from the cache. A server whose connection deadline expired can also report `"pending"` or `"failed"`, depending on timing.

Ask for the status again later in the session. In the TypeScript SDK, call the query's `mcpServerStatus()` method. In the Python SDK, call `ClaudeSDKClient.get_mcp_status()`. The statuses that mark a server as unusable are `"failed"` and `"needs-auth"`, so base your check on those.